**Is there an Anthropic course for someone who runs a small shop and wants to get better at using AI?**

Yes. Claude Academy offers "AI Fluency for small businesses", a course that helps small business owners and their staff build practical skills for collaborating with AI. It is organized around the 4D Framework, a set of four competencies named Delegation, Description, Discernment, and Diligence. The course applies that framework to everyday business tasks such as research, handling customer data, and operations, and it does so with an eye to keeping your AI use true to your business's mission and values.